A ski resort's operations tool sends Claude Opus 5.5 a view of the snowmaking console with the prompt "Describe this window." The reply covers the general layout and skips the small pump reading along the bottom edge. The developer built close-up support, yet it never gets called.

In the Claude API's computer use toolset (`computer_toolset_20260801`), the `zoom` member inspects a region of the display at full resolution. Supported models, Claude Opus 5.5 included, use it when asked about small text or particular UI elements that aren't legible at the screenshot's default resolution. When the close-up doesn't happen as expected, the fix is in the question: ask about one region or element instead of the screen as a whole.

```text
What pump reading is shown in the status bar at the bottom of the console?
```

Tab titles, line numbers and button labels can be singled out the same way.